A platform engineer must run a garden center's shopping assistant on an older Claude model and wants to know what changes for the server that stores the chats.

With a model before 5.5, `shopping_agent_runtime` in Anthropic's commerce-agents repository uses a different loop. The turn's context goes in as a second system block. Grounding reads are forced. The turn ends on its chips, through `round_closes_turn` in `commerce_common/turn.py`.

The change that affects storage is compaction. This loop compacts a long `messages` list, so the host has to watch the `turn_complete` event. When `turn_complete` has a nonzero `results_cleared`, the host stores the whole list again. The engineer adds that check to the code that saves conversations, then reads "Earlier models" in `docs/deployment.md`, which compares the two loops.